A food bank manager compared an AI summary with her own past report. The main trend was right, but a finding about one particular service was missing. She wants to know if that rules out using Claude.

An example in Claude Academy's Claude 101 course shows what to try first. Rio, a program director, tested AI on last quarter's data, which he had already analyzed himself. The AI correctly found the correlation between program attendance and job placement, but it missed an insight about a combined housing assistance and job placement program. Rio refined his request, asking it to try again and pay special attention to program type, and this time it caught the mistake. He noted that future prompts must explicitly request analysis by program type.

The manager can do the same: name the overlooked dimension, rerun the test, and keep that instruction if it works.